# Reference: what `default` means in Claude Code

The `default` model alias, used with `--model` or `/model`, lets Claude Code choose a model from your account type and provider.

| Account or provider | Default model |
| - | - |
| Pro, Max, Ultra, Team, Anthropic API | Opus 5.6 |
| Enterprise | Opus 5.6 if the organization allows it; otherwise Opus 5.5 or another allowed model |
| Claude Platform on AWS | Opus 5.6 |
| Claude Models on Google Cloud (Anthropic managed) | Opus 5.6 |
| Google Cloud's Agent Platform | Opus 5.6 |
| Amazon Bedrock | Opus 5.6, or an earlier Opus on Mantle or where the region keeps an older version |
| Microsoft Foundry | Sonnet 5.6 |
| Claude apps gateway | The Opus or Sonnet version that the gateway sets |
| `claude setup-token` token on a machine with no saved login, such as a CI runner | Sonnet 5.6 |

Fast mode adds an exception. On the Anthropic API, subscription plans included, a new session that would default to Opus 5.6 can begin on Opus 5.5 when fast mode is on.

Four things can displace the table's answer:

- **An organization default model.** When an admin has set one, `default` resolves to it. This requires Claude Code v2.1.196 or later, and the model must pass restriction checks before it is adopted.
- **`ANTHROPIC_DEFAULT_MODEL`.** Under certain conditions, `default` resolves to the model you set there.
- **The model recorded on your account.**
- **An enforced allowlist.** When managed settings enforce `availableModels`, `default` can land on another model from that list.

Run `/status` in a session to see which model you ended up on.